`agents_md_mode`, `agents_md_load` and `agents_md_nested` are the three telemetry events of Claude Code's agents-md mod. `agents_md_mode` is sent once per fresh load, at `session.start`, with the properties `mode` and `is_interactive`. `agents_md_load` is sent at the first context of a load under `claude-md-or-agents-md` and `claude-md-and-agents-md`, the two modes that load `AGENTS.md`. `agents_md_nested` is sent when a Read attached nested files and carries `mode` and `file_count`.